Type, audience, key messages and requirements are the four things Claude examines in a content request before writing anything on-brand. That analysis happens only after brand guidelines have been loaded, and it is the opening step Claude takes under the instructions of the brand-voice-enforcement skill. Claude is pointed to that skill by the enforce-voice command in the Brand Voice plugin, built by Tribe AI for Claude Cowork.